A technology reporter notices that a security vendor reaches its AI model through a cloud provider's service and wants to know why the company chose that route. For Panther, a security monitoring platform for the cloud, Anthropic's case study says the decision to implement Claude in Amazon Bedrock was driven by security and privacy. "The biggest thing is privacy and the single tenancy nature of Panther," said founder Jack Naglieri. "It gives customers a way to access Claude foundation models directly through Amazon Bedrock." Single tenancy means that a customer has its own environment and does not share one. According to the case study, each customer's security data stays within its own AWS environment, never traversing the public internet or being exposed to shared infrastructure.